A university's cloud team buys Claude through Amazon Bedrock and keeps a LiteLLM proxy in front of it. Hannah, the administrator, wants staff to use Claude in Excel through that proxy, with requests passed along in Bedrock's native form.

The Claude Office add-ins (Claude for M365) support this with `gateway_api_format: bedrock` in the add-in manifest. In this format the gateway is a native Bedrock `InvokeModel` pass-through and must expose two endpoints:

```
POST /model/{model-id}/invoke
POST /model/{model-id}/invoke-with-response-stream
```

The first sends a message and returns the complete response, and the second returns a streaming response. Hannah also has to set `gateway_url` so that it points at the pass-through prefix:

```
gateway_api_format: bedrock
gateway_url: https://litellm.example.com/bedrock
```